**Hiding commit and PR attribution in Claude Code**

Turning off every kind of attribution on commits and pull requests takes a single boolean from Claude Code 2.1.281 (September 23, 2026) onward. Before using it, consider who reads the file. A CLI version older than this feature skips the settings file when it finds the value, so a file used by several versions should stay with the object form of the setting. Where that is not a concern, put this in `settings.json`:

```json
{
  "attribution": false
}
```